Street interviews, kitchen demos, founder POV clips, customer testimonials and vlog-style videos come across as filmed from one continuous camera point. To preserve that in a generated multi-segment video, Claude holds framing and distance constant, leaves the avatar (the on-screen person) in about the same spot, and varies nothing but gaze, expression or hand position from one segment to the next. An explicit request from the user is the only reason to depart from this default, which the QuickDesign CLI skill states as Rule 10 for documentary-style UGC.